**Worked example: controlling the cost of a proactive loop in Claude Code**

A proactive loop is one where the user hands off the prompt itself. According to "Loop engineering: Getting started with loops" (Delba de Oliveira and Michael Segner, June 30, 2026), it suits recurring, well-defined work and draws on custom verification skills, `/goal`, `/loop`, `/schedule` and dynamic workflows together. The authors give this prompt for handling incoming feedback:

```
/schedule every hour: check #project-feedback for bug reports. /goal: don't stop until every report found this run is triaged, actioned, and responded to. When fixing a bug, use a workflow to explore three solutions in parallel worktrees and have a judge adversarially review them.
```

Their token advice can be applied to it piece by piece.

*The interval.* `/schedule` creates a routine, a loop that runs in the cloud. This one fires every hour. The authors say not to run routines more often than needed and to match the interval to how often the watched thing changes, so the hourly setting should be compared with how often reports reach #project-feedback.

*The workflow.* Dynamic workflows orchestrate agents and can spawn hundreds of them. The article recommends a pilot before any large run, which here would mean gauging usage on a smaller slice of the reports first.

*The agents.* The `/workflows` command displays the token usage of each agent, and the user can stop an agent at any time.

*The model.* Model and effort level are, in the authors' account, among the biggest levers on what a loop costs. For proactive loops they suggest smaller, faster models for routines and the most capable model for judgment calls.

Both `/schedule` and dynamic workflows were labeled research previews in the article.